**Keeping Claude working during a slow tool call in Ruby**

If a Ruby agent has a tool that runs for minutes, it doesn't have to hold back the turn's other results. It can use async tools on the Claude Messages API: reply straight away with a `tool_result` that has `status: "running"`, then send the outcome once it exists.

The `tools` array must contain the wait tool too. This version limits one wait to 600 seconds:

```ruby
{type: "wait_20261101", name: "wait", max_wait_seconds: 600}
```

Retrying up to 10 times is a client setting in the Ruby SDK, written `Anthropic::Client.new(max_retries: 10)`.